At a coworking space, the builder of a wedding seating-chart agent is about to turn on the pretend login for his local server. He wonders who besides him could get in.

In self-hosted Claude Managed Agents, that pretend login is the mock sign-in provider, which the release includes so that the server's console can be tried on the Docker Compose development stack. It hands an administrator's token to anyone who reaches it.

Two groups beyond him can reach it. On Docker Desktop, the sandbox containers, where the agent's tools run, have access to it. Under some Docker Engine releases before 28.3.3, other machines on his network do as well, and a shared office network is full of those.

For this reason the mock provider is meant for throwaway data only. He fills his test sessions with invented guest names that he can discard afterward.